**Q: People can rate Claude's replies in Claude Desktop now. Surely `otlpContentCapture` decides whether their typed text reaches our collector?**

For ratings it doesn't. In Claude Desktop v20.3155.1 (2026-12-24), every level of the `otlpDesktopLogLevel` managed key except `off` began to also let people rate Claude's replies in the Claude tab. Each rating goes to your organization's collector together with what the person typed, whatever `otlpContentCapture` says.

So the value of `otlpContentCapture` has no effect on the text that comes with a rating. In that release, `off` was the only `otlpDesktopLogLevel` level that didn't make ratings available.